The Conductor MCP server, listed among the plugins in the Claude marketplace, retrieves proprietary performance metrics about a brand. According to its listing, these metrics cover three things: the brand's visibility, its sentiment and its rankings. The data spans two kinds of search engine, traditional search engines and AI search engines. As an MCP server, Conductor makes these metrics available through tools that Claude invokes.